**Q: What decides whether Claude Opus 5.6 can run under Legacy ZDR? Several situations seem to describe us at once.**

Having Legacy ZDR (legacy zero data retention) doesn't automatically make an organization eligible to use Claude Opus 5.6 under it. Work down these cases in order and follow the first one that fits:

1. You run a platform that offers Claude to your own customers.
2. You use Claude through a cloud provider.
3. You have an Anthropic account team.
4. You have no account team.

A platform operator that also has an account team follows the platform rules, because that case comes first. These rules don't apply to requests that use Enterprise Frontier Safeguards (EFS, whose ZDR arrangement is in beta) or to apps that use App Attest.